**Calling Upload File with curl on the Claude API**

Upload File, the Claude API's beta method for uploading a file, is reached at `https://api.anthropic.com/v1/files`. The curl command below declares a multipart body, sets `anthropic-version` to `2026-10-21`, authenticates with the key held in `ANTHROPIC_API_KEY` as a bearer token, and attaches a local file as the `file` form part.

```bash
curl https://api.anthropic.com/v1/files \
    -H 'Content-Type: multipart/form-data' \
    -H 'anthropic-version: 2026-10-21' \
    -H "Authorization: Bearer $ANTHROPIC_API_KEY" \
    -F 'file=@/path/to/file'
```